The Android Reference Map in the Zoom plugin, a partner-built Claude plugin in Anthropic's knowledge-work-plugins GitHub repository, closes with "Drift Signals to Watch", meaning signs of change in the API of the Zoom Meeting SDK for Android. It names two. The first is newly added `AI Companion`, `smart summary` and `avatar` interfaces. The second is legacy helper names that are retained alongside new parallel interfaces.